Adaptive thinking is the mode in which a Claude model decides for itself how much to think, with the effort parameter steering that decision. Claude Mythos 5.1 is one model that uses it, and there it is always on. Extended thinking is a different mode: it is the manual approach found on earlier models, configured through `budget_tokens`.